One working prototype continues long equipment manuals for a farm-machinery dealer. The roadmap adds tool calls, bulk jobs and a backup model for declined requests, and the team expects the same loop to cover all of it.

The loop uses Resumable Messages (Claude API beta, header `resumption-2026-10-08`), which continue a paused turn with a resumption token. Combining them with other features brings extra rules. Tools, message threads and the Message Batches API are covered in the guide "Resumable Messages with other features". One tool rule is that, when resuming, a complete `tool_use` block goes back without a `tool_result`.

A refusal and server-side fallback, where another model takes over a refused turn, have separate rules in "Refusals and fallback with Resumable Messages". The tool calls of a refused response must not be run. Review the matching rules before adding each roadmap item.